**Acting on completed messages in a Ruby tool loop**

Some programs need to look at every finished reply while an automatic tool loop runs, either to keep only certain content or to start an action when a reply arrives. In the Anthropic Ruby SDK, the beta tool runner created with `client.beta.messages.tool_runner` covers this need with a method that yields messages as they complete, once Claude has responded. That method is `#each_message`, and text content can be selected by the class `Anthropic::Models::Beta::BetaTextBlock`.

```ruby
runner.each_message { |message| text_blocks = message.content.grep(Anthropic::Models::Beta::BetaTextBlock) }
```